Where do the numbers show up? Hana, a junior analyst, made Claude call her scoring function through the Claude API and then searched the reply for a sentence containing the scores. When a tool is forced with `tool_choice={"type": "tool", "name": "print_sentiment_scores"}`, the answer arrives as a `tool_use` block: a content block holding the tool's `name` and an `input` that Claude fills in. The response's `stop_reason` is `tool_use`.

On `claude-haiku-5-5`, the tweet "Holy cow, I just made the most incredible meal!" produced this in the Python SDK:

```python
ToolUseBlock(id='toolu_01...', input={'positive_score': 0.95, 'negative_score': 0.02, 'neutral_score': 0.03}, name='print_sentiment_scores', type='tool_use')
```

Hana should read blocks by type rather than by position, since Claude Haiku 5.5 may return thinking blocks before the `tool_use` block. Forcing a tool is rejected with a 400 by Claude Opus 5.5, Claude Sonnet 5.5 and Claude Fable 5.1.